Whenever Sofia, a research scientist, clones her lab's private repository by hand, a small window asks for her password. Adding the same repository as a plugin catalog in Claude Code showed no window and failed with `fatal: unable to get password from user`.

Claude Code clones a marketplace, its term for a plugin catalog, without any interaction. It disables git's prompts and askpass programs (helpers that ask for a password), including one set in `GIT_ASKPASS`, and it runs SSH in batch mode. If git needs to ask for something, the clone error contains `fatal: Cannot prompt because user interactivity has been disabled`, `terminal prompts disabled`, or `fatal: unable to get password from user`.

Only credentials that git can obtain without a prompt or askpass program will succeed. For HTTPS, Sofia needs a token held in her git credential helper. For SSH, she needs a connection that doesn't ask for a passphrase.